**When should a Safety Case's messages be fetched?**

Fetch and store them the moment the Safety Case from Anthropic reaches you. The expiry clock runs from the time the message was created, lasts 28 days at most, and keeps running while the Safety Case is open. Access can also end ahead of schedule, so the stated expiry is only an upper bound. In the beta Safety Cases API, each read of a flagged message reports that expiry time in the `content_expires_at` field.